"Tying it all together" is an 8-minute lesson in AI Fluency for K-12 Educators, a Claude Academy course. Its video follows a complete end-to-end 4D workflow on a real teaching task. The name 4D refers to four competencies: Delegation, Description, Discernment, and Diligence. Viewers see all four applied to one piece of an educator's work from beginning to finish.